**Q: I assumed `more-gohighlevel-tools` in the Lead Follow-Up for GoHighLevel plugin was just extra follow-up features. Have I got that wrong?**

Yes, its scope is the opposite. In MakeBox's Lead Follow-Up for GoHighLevel plugin, the `more-gohighlevel-tools` skill handles the parts of GoHighLevel other than lead follow-up, and it can both read and change them. It also shows everything MakeBox can do in GoHighLevel. Its description says to use it when no other installed skill fits the request. Lead follow-up tasks have their own skills in the plugin, such as `write-follow-ups` for replies and `find-waiting-leads` for unanswered leads.